**A letter to a new teammate who wants to try a team of models**

Welcome to the cost project. Your first suggestion was to make our Claude app cheaper by arranging several models into a team, so let me explain where that idea sits in the eval-driven search we follow.

It sits last, at Step 6, and most searches never get there. The evidence comes from representative benchmark evals: in each comparison that was measured, a lone strong model with its effort set correctly beat all the team shapes when cost and score were viewed together. Our eval could differ, and re-measuring on it is always expected, but that is the prior to start from.

Be careful about what you compare against. The bar for a team is the model×effort frontier from Step 2, the set of cost and score results we got by varying model and effort level. If lowering effort on one model already reaches the point your team reaches, the team has bought nothing, since the effort dial gives that away free.

Before spending eval runs, do a task-shape preflight, and only if one of three documented exceptions describes us:

- we are constrained to a cheap or non-Claude executor, the model that carries out the task;
- the executor is genuinely weak;
- the task produces an artifact that is visible and checkable.

The last one deserves a word. One model can check another's output, and that verification transfers. Capability does not transfer in the same way. A task that leaves something inspectable behind is therefore one of the rare shapes where a team merits a test.